**Q: What does `whiteboard:write:admin` actually let a Zoom app do?**

It is associated with two APIs: Update whiteboard basic information and Delete a whiteboard. That pairing comes from the classic OAuth scopes reference in the partner-built Zoom plugin for Claude, kept in the anthropics/knowledge-work-plugins repository at `partner-built/zoom-plugin/skills/oauth/references/classic-scopes.md`. The reference lists each scope (a named permission for a Zoom app) with the APIs tied to it.

The description given for this scope is "Update or trash my whiteboard", the same wording used for `whiteboard:write`. The two API lists differ, though. `whiteboard:write` covers Delete a whiteboard and Create a new whiteboard, so deletion is the only API the two scopes share.